`run_in_background` lets a Bash or PowerShell command in Claude Code run in the background, and since version 2.1.285 (September 29, 2026) such commands have stopped after a time limit. The limit is the command's `timeout` given with `run_in_background`. It defaults to 30 minutes and cannot exceed 2 hours. Claude is notified when a command is stopped this way.